**Browser-based flows requested by MCP servers**

An MCP server that needs a step done in the browser can ask Claude Code to open that flow, a capability that came with Claude Code 2.1.281. The request works on 2026-07-28 protocol connections. A server may be unable to confirm completion, and in that case the screen is not left showing a waiting dialog. The mechanism is called URL-mode elicitation.